Claude for Teachers can act as a coach for the teacher, in addition to planning lessons for students. It analyzes the teacher's teaching, using each day's lesson as its material, and offers coaching based on that analysis. The timing belongs to the teacher: the coaching runs on a schedule that the teacher sets, such as every school day at four.